**Context hydration without prefill**

Context hydration means periodically refreshing or injecting context, a job often paired with keeping Claude's role consistent. Prefills (partial assistant messages for Claude to continue) once did this, but Claude 4.6 and later models and Claude Mythos Preview do not support them on the last assistant turn. For very long conversations, move those reminders into the user turn. In a more complex agentic system, consider hydrating during context compaction or through tools that contain context, exposed or encouraged by heuristics such as the number of turns.